**Q: I'm the Owner of our Claude organization, so I should be able to link Slack for Claude Tag. But `@Claude connect` answers "Only Slack workspace admins (or Enterprise Grid org admins) can link this workspace to a Claude organization." Is my Owner role broken?**

Your Owner role is fine, but it doesn't satisfy this check, which looks at the Slack-side role. Slack reported that the person who sent `@Claude connect` doesn't hold the workspace admin role, so Claude issued no pairing code. Ask a Slack workspace admin to run `@Claude connect` instead. On Enterprise Grid, a Grid organization admin works too. If the fix worked, their reply contains a pairing code, which goes to whoever runs Claude Tag setup in the console and expires after 15 minutes.